**Giving a Bedrock agent memory tools in Terraform**

Memory tools can be added to a Managed Agents agent on Amazon Bedrock and configured at two levels, neither of which is required. One level applies to every tool in the set and is written as `default_config`. The other is a list of overrides for individual tools, `configs`, where null counts as an empty array. In the Anthropic Terraform provider, both sit under `memory_toolset_20261030`, an entry in the `tools` list of `anthropic_beta_bedrock_agent`.

```terraform
tools = [{ memory_toolset_20261030 = {} }]
```